**Claude Sonnet 5, Opus 5 and Opus 4.6 on Bedrock**

Claude Sonnet 5 has the base Amazon Bedrock model ID `anthropic.claude-sonnet-5` and takes four inference profile prefixes: `global`, `us`, `eu` and `au`. The `jp` prefix is not among them. Claude Opus 5 (`anthropic.claude-opus-5`) and Claude Opus 4.6 (`anthropic.claude-opus-4-6-v1`) support the identical set. A prefix plus a period plus the base ID forms the value to pass, and the prefix sets AWS's routing, for example `au.anthropic.claude-sonnet-5`.